Billing tickets can end up in two places. A plain billing inquiry stays with frontline support (Tier 1), whereas a refund request, a contract dispute or a complex billing adjustment moves to Billing/Finance. Separately, a vulnerability report, a compliance question or a concern about data access is sent to the Security team. These assignments appear in the routing table of the ticket-triage skill, which Anthropic includes in its customer-support plugin for Claude.